**Re-running a tool from a button in an MCP App**

A **Roll again** button inside an MCP App's frame has to run the server's `roll_dice` tool a second time and redraw the dice. The request travels through the host, and the returned result goes to the same drawing function, `show`, that handled the first roll. Below, `$` looks up an element by id, `lastArgs` remembers the tool's arguments, and `app` is the MCP Apps SDK's JavaScript `App` client:

```js
$("again").onclick = async () => show(await app.callServerTool({ name: "roll_dice", arguments: lastArgs }));
```

The method that makes the repeat call is `app.callServerTool`.